# Design note: where raw tool data lives under Programmatic Tool Calling

An agent that analyzes bulky tool output has to process that output somewhere. With traditional tool calling on the Claude API, the model may be able to batch operations into a single turn, but every raw record the tools return is sent through its context. Programmatic Tool Calling (PTC) avoids this: Claude writes code that calls the tools and handles their results in the code execution environment, so the code can drop irrelevant data before it reaches the model.

The expense example in the Claude Cookbook (November 24, 2025, Python, `claude-sonnet-4-6`) showed the effect. Its mock API had three functions: `get_team_members`, `get_expenses` and `get_custom_budget`. Claude's code parsed the expense JSON, filtered by status, summed amounts by category and compared totals against budget limits. What it printed at the end was a short report rather than line items, with only four things per over-budget employee: name with ID, budget limit, travel spending and the amount over. One entry read:

```
Grace Taylor (ENG007)
  Budget Limit: $5,000.00 (Standard)
  Travel Spending: $5,289.35
  Exceeded By: $289.35
```

That report arrived as the first of two content blocks in the final API response, a Code Execution Result with success status and exit code 0. The second block was Claude's text summary, which repeated the report's figures for Alice Chen, Carol White and Grace Taylor. The response's stop reason was `end_turn`.